Claude Models on Google Cloud (Anthropic managed) and the Claude API have a beta capability in common: after a refusal, the request can be tried again on a different model without leaving the original API call. These two are the supported platforms for it, and both list it as beta. The capability is named server-side fallback, and its header is `server-side-fallback-2026-07-01`.